To make sure that a Terraform configuration only ever touches one Anthropic organization, copy that organization's UUID-shaped ID from the Organization settings page of the Claude Console and hand it to Terraform, replacing the placeholder:

```bash
export TF_VAR_organization_id="00000000-0000-0000-0000-000000000000"
```

Declare a string variable of the same name and wire it into the provider block:

```hcl
variable "organization_id" {
  type = string
}

provider "anthropic" {
  organization_id = var.organization_id
}
```

From then on, the beta Anthropic Terraform provider halts any plan run with another organization's credentials. The `organization_id` argument is what triggers that check.